Before handing an agent on Amazon Bedrock to a new operations team, Marcus wants to write down which tools it has and how their permissions are set.

The Get Agent (Amazon Bedrock) endpoint of the Claude API beta, `GET /anthropic/v1/agents/{agent_id}`, returns the Managed Agents agent. In the example response, `tools` holds two entries:

```json
"tools": [
  {
    "configs": [],
    "default_config": {
      "enabled": true,
      "permission_policy": {"type": "always_ask"}
    },
    "type": "agent_toolset_20260401"
  },
  {
    "configs": [],
    "default_config": {
      "enabled": true,
      "permission_policy": {"type": "always_ask"}
    },
    "mcp_server_name": "example-mcp",
    "type": "mcp_toolset"
  }
]
```

One entry has the type `agent_toolset_20260401` and the other `mcp_toolset`. Each has a `configs` array and a `default_config` with `enabled: true` and a `permission_policy` of type `always_ask`. The `mcp_server_name` value `example-mcp` matches the name of a server in the response's `mcp_servers` array, so Marcus can link that toolset to its MCP server.